**Claude API: endpoint for listing everyone in my org? And for looking up one person?**

Two beta endpoints under `/v1/organizations/users` cover this. List Users returns the organization's members, and Get User retrieves a single member of the organization by user ID:

```
GET /v1/organizations/users
GET /v1/organizations/users/{user_id}
```

Call List Users when you want the membership of the organization. Call Get User when you already have a member's user ID, and put that ID in the path in place of `{user_id}`. Both endpoints use the `GET` method.